**Q: Our code returns NULL both for out-of-memory and for structural errors. How does the Claude Code Migration Kit want that translated?**

As two different things. The error-recovery rule in the kit's `templates/RULEBOOK.md` observes that allocation-failure returns and structural-error returns often share one sentinel in the original code, such as NULL, None or -1. In the target language they must not share one construct.

An allocation failure aborts the operation. A structural error, by contrast, records the error and returns whatever partial result the original code returned. To keep the distinction explicit, every guard row in the inventory, the kit's per-site lookup table of decisions (see `templates/inventory.tsv`), records which kind it is: `allocation-guard` or `precondition-guard`.